Attendants at a parking operator have used a Claude-based rate explainer for a year, and now drivers will get it in the mobile app. The admin signs in to declare that outsiders will use the product, expecting to make the change alone in a minute.

The change is from **Internal use** (only the company's team uses Claude) to **Customer use** (people outside the business use the product). Anthropic support handles some of these switches instead of the Verification Portal (portal.anthropic.com). Examples include organizations whose company accepted the terms for Enterprise Frontier Safeguards (EFS, in beta on Claude Platform), organizations with Cyber Verification Program access, and organizations with any form of zero data retention.

The parking operator accepted the EFS terms, so the admin contacts support ahead of the launch. Switching ends access that is only for internal use and can block some requests.